**Q: I'm porting a report between warehouses and my "add seven days" line keeps breaking. How do the main dialects write date math?**

Each has its own form. The sql-queries skill in Anthropic's knowledge-work-plugins Data Analyst plugin lays them out:

```sql
-- PostgreSQL
date_column + INTERVAL '7 days'

-- Snowflake and Redshift
DATEADD(day, 7, date_column)
DATEDIFF(day, start_date, end_date)

-- BigQuery
DATE_ADD(date_column, INTERVAL 7 DAY)
DATE_SUB(date_column, INTERVAL 1 MONTH)
DATE_DIFF(end_date, start_date, DAY)
TIMESTAMP_DIFF(end_ts, start_ts, HOUR)
```

Argument order matters most in the difference functions. Snowflake and Redshift put the unit first, then the start date, then the end date. BigQuery's `DATE_DIFF` and `TIMESTAMP_DIFF` put the end value first and the unit last, so a translation has to reorder the arguments as well as rename the function.